**Unlinking a GitHub account from a Claude organization: effects**

Unlinking a GitHub account, which an Owner does on the Git providers page of a Claude Team or Enterprise organization, stops features such as Code Review from working on the account's repositories for that organization. Scheduled tasks that a Claude agent identity runs on those repositories turn off, while members' own cloud scheduled tasks stay on. One precaution comes first: if the organization runs Claude Approvals on the repositories, turn Approvals off there before unlinking, or a required check can block merges.